`AnthropicGoogleCloudClient`, `googlecloud.NewClient()`, `GoogleCloudBackend`, `Anthropic\GoogleCloud\Client`, `Anthropic::GoogleCloudClient`, and `google_cloud::Client` are the SDK entry points for Claude Models on Google Cloud (Anthropic managed) in C#, Go, Java, PHP, Ruby, and Rust, in that order. Each one succeeds a client for the other Google Cloud offering, Claude Models on Google Cloud (Google managed). Listed in the same language order, the clients being replaced are `AnthropicVertexClient`, `vertex.WithGoogleAuth()`, `VertexBackend`, `Anthropic\Vertex\Client`, `Anthropic::VertexClient`, and `vertex::ClientBuilder`.